**Should I store a response whose `content` has no blocks?**

*My loop appends every assistant response to `messages`. With async tools I sometimes get `end_turn` and empty content. The API doesn't reject the history, so I figured it's harmless.*

Acceptance doesn't make it harmless. On the Claude Messages API, the response that ends Claude's turn while an async call (one answered with `status: "running"`) is pending can be empty. The API does accept that empty response in `messages` with the late result after it, but Claude might then call the `wait` tool and never report the result. Add a check before appending: if the response's `content` has no blocks, leave the response out of `messages`.